Planning a change-history screen for a chain of veterinary clinics, a developer sketches two collectors. One would watch the scripts that reconfigure Claude in the clinics' Slack, and the other would catch what practice managers click in claude.ai.

One collector is enough. A change to Claude Tag records the same Activity Feed events whether it comes through the Claude Tag API or through claude.ai, so a single Activity Feed query finds changes from both places. The screen needs one event parser rather than two.

A few changes are exceptions to this matching, and replacing a secret is one of them, so the parser should not assume identical events there. The feed records changes only while the organization's Compliance API is on. The Claude Tag API is in beta and available to Claude Enterprise organizations only.